**Required contents of the MCP Filesystems Working Group's accepted work**

The success criteria of the Model Context Protocol (MCP) Filesystems Working Group place four requirements on its accepted work. It must record the group's conclusion on whether MCP can support a `seek` operation. It must define an optimistic concurrency control mechanism, and it must define a set of typed errors. Finally, it must specify the interaction with `notifications/resources/updated`, the time-to-live field `ttlMs`, the cache scope field `cacheScope` and the `lastModified` annotation.